**Planning question: we'll prototype with plain requests on Anthropic-managed Claude in Google Cloud, then rebuild as a managed agent. Will we lose effort control for our model along the way?**

No. On Claude Models on Google Cloud (Anthropic managed), effort, which governs how many tokens a response uses, is available for the same eighteen models in the Messages API and in Managed Agents. They are Claude Fable 5.2, 5.1 and 5; Claude Mythos 5.2, 5.1 and 5; Claude Opus 5.6, 5.5, 5, 4.8, 4.7, 4.6 and 4.5; Claude Sonnet 5.6, 5.5, 5 and 4.6; and Claude Haiku 5.5.

What changes is where the value goes: `output_config.effort` on a Messages API request, versus `effort` on the agent's model object or in a session's model override. The default level can also differ for some models.